**A second pair of eyes on a long session**

After a three-hour refactor of a billing module, Priya often finds something that both she and Claude overlooked. Her habit has been to stop now and then and ask, "Did we miss anything?"

Claude Code has a built-in option for this, called "You should know". It arrived in version 2.1.287 on October 1, 2026, as a mod, meaning a plugin that modifies deeper Claude Code behavior. A side agent watches the session and flags things that the user or Claude might miss. Priya turns it on by typing this command in Claude Code:

```
/plugin enable cc-plugin-you-should-know@builtin
```

Two conditions apply: the mod is for first-party sessions, and those sessions need telemetry on. Priya checks that her setup meets both before she relies on it.